**When a workspace can't move to your own storage**

An Admin API attach request can fail with a `message` stating that the workspace can't move to your own storage. The alternative is to create a workspace that has the Google Cloud Storage bucket attached from the start. A successful attach can also do more than set a storage location: for one kind of workspace, it switches the workspace over to Enterprise Frontier Safeguards, a beta offering on Claude Platform. That switch applies to workspaces on Legacy Zero Data Retention (ZDR).